**Banner reporting that connectors couldn't load**

A Claude Enterprise member may see a banner saying connectors couldn't load, along with a retry. During that interval nothing extra opens up: a blocked tool stays cut off from the connected service, such as Slack or Google Drive, because a failure resolves toward denial of access and never toward a grant. This is how Claude handles a brief failure to load the member's custom-role connector permissions.